**Q: Suppose my `db-reader` subagent tries a DROP TABLE anyway. Does it fail silently, or does the subagent find out?**

It finds out. In the Claude Code `db-reader` example, a `PreToolUse` hook runs a validation script before Bash calls. DROP is one of the script's keywords, along with INSERT, UPDATE, DELETE, CREATE, ALTER, TRUNCATE, REPLACE and MERGE. When a command contains any of them, Claude Code blocks the command and the subagent sees this message:

```
Blocked: Write operations not allowed. Use SELECT queries only.
```

The script produces that result by writing the message to stderr and exiting with code 2. A write that uses none of the keywords isn't blocked by the hook, so connect with a read-only database user.